**Hunting for the delete control**

A language school suspends an administrator's access while it looks into odd account activity. Its developer signs the person out with the Claude Enterprise Admin API (`POST /v1/organizations/users/{user_id}/sign_out`, in beta), yet membership changes keep arriving from a credential that the administrator made last term.

Sign-out leaves API keys working, and that includes Admin API keys that the person created. A role change or departure doesn't help either: a `write:members` key keeps working after its creator changes role or leaves the organization.

Stopping an Enterprise Admin API key means deleting it. Open `https://claude.ai/admin-settings/api-access` (**API** under **Organization settings** in claude.ai) and delete the key in the **Keys** section. When the key doesn't appear in that list, delete it at `https://admin.claude.com/api-keys`.